Scoring “effective output” over lines of code is how Salesforce judges engineering work now that thousands of its engineers run teams of agents with Claude Code. Guardrails, its leaders say, let them ship faster with fewer bugs. These explanations came from President and CTO Muralidhar Krishnaprasad and Distinguished Architect Richard Pack in the Salesforce episode of Office Hours with Boris Cherny on claude.com.